Monthly spend keeps climbing at a real-estate startup, and users complain about waits. The app does two things with Claude Fable 5.2 (`claude-fable-5-2`): it tidies up listing descriptions, and it works through multistep neighborhood investment analyses. Both calls were copied from one template that sets nothing about how hard the model should think.

The effort parameter addresses this. For Claude Fable 5.2, effort is the control over thinking depth, latency, and cost. It steers adaptive thinking, the always-on mode in which the model decides how much to think. Left unset on the Claude API, effort defaults to `high` for this model, so the quick rewrite runs at the same level as the deep analysis.

The startup should pick a level per workload: set one for listing cleanup and decide separately on one for the investment analysis.